More memory or a ready-made index are the two remedies on offer when building a STAR index fails. Memory is raised by adding `--max_memory '64.GB'` to the command, while an index built beforehand is handed over through `--star_index`. The advice applies to nf-core/rnaseq 3.22.2 and comes from the reference page in the nextflow-development skill of Anthropic's Bio-Research plugin. A minimal run with the memory setting added reads:

```bash
nextflow run nf-core/rnaseq -r 3.22.2 -profile docker \
    --input samplesheet.csv --outdir results --genome GRCh38 --max_memory '64.GB'
```